**Monday's `claude_proj_file_...` ID worked; today the Compliance API returns 404. A colleague only edited and saved the file.**

The save explains it. In the new projects experience, a file receives a fresh `claude_proj_file_...` ID each time it is saved. An ID captured before the latest save usually returns 404 with `No file is found with the provided id.`, even though the file is still there.

Fetch the current ID by listing the project's attachments:

```text
GET /v1/compliance/apps/projects/{project_id}/attachments
```

Store the project ID next to the file ID so your job can repeat that lookup before concluding that anything was deleted.